**`end_turn` in Resumable Messages**

`end_turn` is one of the `stop_reason` values that close a turn in Resumable Messages, the Claude API beta that lets an assistant turn run across several requests. Append that response's `content` to the single `assistant` message that holds the whole turn. The next `user` message then goes out with no resumption token. In this Python sketch, `messages[-1]` is the turn's existing `assistant` message and `final` is the last response:

```python
messages[-1]["content"] = [*messages[-1]["content"], *final.content]
messages.append({"role": "user", "content": "Now summarize the guide."})
# Send the next request with no token
```